Six weeks passed between the project's start in November 2025 and the release of a first AI agent to several thousand beta customers. Part of the credit for that pace went to the legal, risk and security teams, which co-built the solution, in the view of AI Lab Business Unit Manager Sophie Cornay. Anthropic's case study gives this timeline for the Claude-powered agents developed at the financial services company Qonto.